**Equal weighting in a combined score**

Averaging is a simple way to combine the model grader score and the syntax grader score in a Claude prompt evaluation. It gives equal weight to content quality, which the model grader measures, and technical correctness, which the code grader measures. The even split is adjustable: change the weighting according to what matters more for your specific use case. In Python the average looks like this:

```python
score = (model_score + syntax_score) / 2
```